Anthropic's system card for Claude Sonnet 3.7, titled Claude Sonnet 3.7 System Card, holds performance and safety details for that model. Its title and its URL order the words differently. The title places "Sonnet" ahead of the version number, while the URL spells the model as `claude-3-7-sonnet`, with the version digits first. The full address is https://www.anthropic.com/claude-3-7-sonnet-system-card.